A journalist working on a story about state taxes has added a reference plugin to Claude and wants to know exactly what it exposes before she plans her research. AdvisorWorld Reference Data, listed in the Claude marketplace for U.S. state income, estate, and inheritance tax reference data, provides seven tools:

- `compare_estate_tax`
- `compare_states`
- `compute_state_tax`
- `dataset_info`
- `estate_dataset_info`
- `get_estate_tax_profile`
- `get_state_tax_profile`

Together they serve the plugin's stated purposes: looking up and comparing sourced data, estimating state income tax when the required inputs are substantiated, and inspecting dataset versions and coverage. Every one of the seven is read-only and needs no account or API key, and what they return is reference information rather than tax or legal advice.